When you want Claude to operate inside your own software and draw on the context held in your external tools, you can either use a remote Model Context Protocol (MCP) server that someone already hosts or write one yourself. Both routes reach Claude as a custom connector. Keep in mind that this path allows connections to services Anthropic has not verified, and that a connected Claude does more than look at them: it can also perform actions there.